Claude Science, Anthropic's agentic research app, has an OS-level sandbox with deny-by-default network egress sitting underneath its plans and approval cards. A human-approval broker works with it and gates seven kinds of action: code execution, network grants, host file access, deletions, MCP tools, remote compute, and skill persistence. Agents in the app therefore depend on a person's approval for those operations.